Creation and execution are separate moments for a dynamic workflow run in a Claude Managed Agents (beta) multiagent session. Seeing `workflow_run.created` does not mean work has begun, because some time can pass before execution starts. The start of execution is signalled by `workflow_run.status_running`. A client should also allow for a different order: when a run is idle from the outset, `workflow_run.status_idle` might be the first status it reports.